**`org_directory_sync_activated`**

`org_directory_sync_activated` is an activity type in the Compliance API feed at `GET /v1/compliance/activities`, represented by the `OrgDirectorySyncActivated` object. It records that organization directory sync was activated. The object includes an `actor` along with the optional fields `type`, `id`, `created_at`, `organization_id` and `organization_uuid`, and it has no fields specific to this event.